**The `flagged_messages:read` scope (Safety Cases API, Claude Platform)**

`flagged_messages:read` is the scope that an access token for flagged messages needs on Claude Platform. Its user or service account must have the admin role as well. When a message read, meaning a request to read a flagged message, returns 403, send a token that meets both requirements. If these variables hold other credentials, clear them:

```bash
unset ANTHROPIC_API_KEY ANTHROPIC_AUTH_TOKEN
```

Organizations with an IP allowlist have one more condition: the request has to be sent from an address on that list.